**Worked example: asking about a project with Zoom Agentic Search**

Suppose a project lead returns from a week away and wants to know where a product launch stands. The launch was discussed in several Zoom meetings, a chat thread and a planning document. This example follows how Zoom Agentic Search, as its Claude Marketplace listing describes it, would apply.

*The question.* The lead types an ordinary sentence within Claude, such as "Where did the team land on the launch plan?" Zoom Agentic Search accepts natural-language questions, so the wording can stay plain.

*The search.* The product lets users search their Zoom conversations and connected data sources in one place. The lead asks once, even though the discussion is spread over several locations.

*The access boundary.* Zoom Agentic Search is described as permission-aware by design. Its retrieval respects the permissions that the lead already has, and it comes with admin controls.

*The answer.* What comes back is a synthesized response, drawn from the lead's meetings, notes, chat threads and documents.

*The work it replaces.* The listing presents asking directly within Claude as the alternative to analyzing raw transcripts or chaining multiple tools together. It says the response takes the user's latest meeting summaries, work conversations, documents and connected data sources as its context.